**Timeline of an mcp-server-fhir Session**

mcp-server-fhir is the experimental, pre-release FHIR connector in Anthropic's `healthcare` plugin, run as a stdio subprocess. A session passes through the stages below. Its three auth/session tools, `connect({base_url?, client_id?, bearer_token?, scope?})`, `connect_complete({callback_url})` and `disconnect()`, prompt every time they are called.

**Opening the connection.** A call to `connect()` without arguments takes `FHIR_BASE_URL` and `FHIR_CLIENT_ID` from the environment and begins SMART standalone authorization with PKCE (Proof Key for Code Exchange).

**Agreeing on scope.** Unless another `scope` is given, the request uses `user/*.rs`, which grants read and search only and covers the whole panel with a single login. If the FHIR server does not advertise `permission-v2`, the scope syntax falls back from v2 to v1.

**Signing in.** On a desktop, the browser opens and the server listens on `localhost:53682/53683`. In a headless or VM environment, marked by `FHIR_AUTH_MODE=manual`, the tool returns the sign-in URL instead, and the user finishes by handing the pasted callback URL to `connect_complete`.

**During the token's life.** The connection, meaning the base URL together with the access token, is cached in `os.tmpdir()` with a TTL of at most 1 hour. The cache has mode 0600 and is ownership-checked. If the host respawns the stdio subprocess, the cached connection survives.

**After expiry.** The refresh token exists in memory only and is never written to an OS keyring. A fresh SMART login is therefore needed once per session or host where the access token has expired.